A pull request at an online auction house widens Claude API access so that a new lot-description writer can get in. It replaces one workload's full SPIRE identity with a path ending in a star. The reviewer notices that an unrelated bid-metrics exporter is registered under the same path.

In a Workload Identity Federation rule, `subject_prefix` matches the workload's SPIFFE ID, and it should be as specific as the workload allows. A wildcard such as `spiffe://prod.example.com/ns/inference/*` is right only when every workload registered under that path should map to the same Anthropic service account. The exporter should not, so the change fails that test.

The fix is to keep an exact value, such as `spiffe://prod.example.com/ns/inference/sa/worker`, and to match the new writer by its own full SPIFFE ID.